**Q: A colleague told me a government app embedding Zoom meetings on the web has only one route, which is installing a special npm build. True?**

That is one of two routes. A government application using the Zoom Meeting SDK for Web with Zoom for Government (ZFG) first applies for SDK credentials at the ZFG Marketplace, marketplace.zoomgov.com. After that, the Zoom plugin's web reference in Anthropic's knowledge-work-plugins repository offers a choice. Option 1 is the ZFG-specific npm package your colleague mentioned, a ZFG version of `@zoom/meetingsdk`. Option 2 is configuring ZFG endpoints, such as `webEndpoint: 'www.zoomgov.com'`, and it is shown for both Client View (the full-page UI) and Component View (the embeddable components).